**Q: My understanding is that I register my custom video source first and join the Zoom meeting afterwards. Have I got the order right?**

Yes, that matches the Windows Meeting SDK example in the Zoom plugin of anthropics/knowledge-work-plugins. The code gets an `IZoomSDKVideoSourceHelper` from `GetRawdataVideoSourceHelper()`, passes your source to `setExternalVideoSource`, and then joins. At that point your custom video becomes the "camera":

```cpp
ZoomSDKVideoSource* videoSource = new ZoomSDKVideoSource("my_video.mp4");

IZoomSDKVideoSourceHelper* videoSourceHelper = GetRawdataVideoSourceHelper();

videoSourceHelper->setExternalVideoSource(videoSource);

meetingService->Join(joinParam);
```

Here `ZoomSDKVideoSource` is the example's own class, which implements the virtual camera interface `IZoomSDKVideoSource` and takes a video file name in its constructor.